A recipe app has Claude write week-long meal plans into a tool, and its developer wants the plan to fill the screen progressively. The launch checklist has a data handling row for each API feature, so she needs the facts for this one.

The feature is fine-grained tool streaming, which delivers tool input as Claude generates it, without server-side buffering or JSON validation. It is eligible for zero data retention, with one condition: restrictions apply to Covered Models. The eligibility applies to the `/v1/messages` endpoint. Her entry should record both the eligibility and the restriction, because the feature's availability on every Claude model doesn't remove that restriction.

To build it, she sets `eager_input_streaming` to `true` on the meal plan tool, enables streaming on the Messages API request, and guards the parse of the accumulated JSON.